**Q: Worksheets often end with a big empty gap or a question chopped off at the bottom. How does Claude's lesson plan skill for teachers handle page breaks and leftover room on a designed page?**

The `k12-lesson-plan-creation` skill in anthropics/k12-teacher-skills addresses both problems in `rendering/claude-artifact.md`. Claude plans each page's height before writing it and budgets the height of each element, because anything rendered past a page's limits is cut off. It fills a page before starting another, and a new page begins only when the next task or section won't fit or where `lesson.json`, the lesson's content file, starts one. When a writing space or grid is last on a page, it runs down to the bottom margin. The extra height goes to the space someone writes in and never to a header.